# How to add the Anthropic SDK for Go to a project and create a client

These steps take a Go project from having no Claude API access to holding a client, the object through which the Anthropic SDK for Go sends requests.

**1. Check the Go version.** The SDK needs Go 1.25 or a later release. Upgrade an older toolchain before you continue.

**2. Add the dependency.** To record the SDK explicitly at a known version, run the command below. The `@v2.27.0` ending selects version v2.27.0.

```sh
go get -u 'github.com/anthropics/anthropic-sdk-go/v2@v2.27.0'
```

**3. Import the packages.** The main import path ends in `/v2`, and that suffix is part of the path. Although the last path element is `v2`, the package name that you type in code is `anthropic`. Client options live in a second package, `option`, which needs its own import line under the same `/v2` path.

```go
import (
	"github.com/anthropics/anthropic-sdk-go/v2" // imported as anthropic
	"github.com/anthropics/anthropic-sdk-go/v2/option"
)
```

**4. Build the client.** Call `anthropic.NewClient` and pass it options. An option is a value produced by a function in the `option` package that configures the client. `option.WithAPIKey` is the one that supplies an API key; replace the placeholder string with your own key.

```go
client := anthropic.NewClient(
	option.WithAPIKey("my-anthropic-api-key"),
)
```

Notice that the two packages meet in this call: the constructor comes from `anthropic`, while its argument comes from `option`. The `client` value is now ready for requests such as `client.Messages.New`.